Safety Analyses is Section 9.4.4 of the FDA clinical protocol template in the clinical-trial-protocol skill of Anthropic's anthropics/healthcare repository. It asks how safety endpoints will be analyzed, for example as summary statistics during treatment and/or as change scores from baseline such as shift tables. If the study is evaluating a formal safety endpoint, all of the factors required in Section 9.4.2, Analysis of the Primary Efficacy Endpoint(s), should be included here too.